**Q: Is it all or nothing? I'd like Transcripts and Safety Cases to stop being copied into our Enterprise Frontier Safeguards bucket without retiring the bucket.**

**A:** You can stop just those. In the Claude Console, on the workspace's **Data retention** page, select **Not copied to your storage** under **Safety Case and Transcript storage**. You do this instead of switching the workspace to a different card, which would take it out of Enterprise Frontier Safeguards (EFS, in beta).

If the customer-owned bucket still receives Sealed Safety Data, stop there. The remaining steps for retiring a bucket, such as deleting its storage destination or removing Anthropic's access by deleting the IAM roles, aren't for you, because Anthropic is still writing to that bucket.